**Worked example: a firm associate using Litigation Legal**

This hypothetical sequence follows a plaintiff-side associate using four items from Litigation Legal, a plugin in the Claude marketplace. The order is illustrative, and the behavior of each item is as the plugin's listing describes it.

*Setup.* The associate begins with `cold-start-interview`, the plugin's house cold-start. Its role branches are in-house, firm associate and solo, and its side branches are plaintiff, defense and both, so he follows firm associate and plaintiff. The interview records risk calibration, landscape and house style.

*Demand.* With an intake completed, he turns to `demand-draft`. The letter is gated on a privilege / FRE 408 / waiver / admission checklist, where FRE stands for the Federal Rules of Evidence. The tool supplies .docx output and a post-send checklist, and it offers to create a matter.

*Facts in order.* Next he runs `chronology` over the document sources he has declared and the files he has uploaded. It extracts dated events, removes duplicates, and tags each event by its significance under the matter theory. Since the tool updates chronologies as well as building them, he can return to it when more documents arrive.

*Briefing.* A request of the form "draft the [section]" calls for `brief-section-drafter`. The section it drafts follows house style and stays consistent with the case theory. Each fact is cited, each case is checked, and each argument is connected to the theory.